**Why listing a Skill is only part of the setup**

An Agent Skill produces its result by having Claude run the Skill's code, so a Claude Messages API request needs a way to run code. Naming the Excel Skill `xlsx` in `container.skills` doesn't cover that requirement. Two more things must be checked: the chosen model, for example `claude-opus-5-6`, supports running code through the tool, and the tool itself is enabled in the request. The required tool is the code execution tool, declared in Python like this:

```python
tools=[{"type": "code_execution_20260521", "name": "code_execution"}]
```